Compaction latency on the Claude API comes down to which turn waits. Compaction replaces older turns with a summary that the model writes on the server, and producing that summary is a generation with its own duration. With a token threshold as the trigger, the request that crosses the threshold writes the summary before anything else, so whoever sent that turn waits longer. The on-demand form, where it is offered, works differently: a separate background request, sent while there is still room, returns the summary and holds up no turn.